**The reply footer in Claude Tag**

The footer under each Claude Tag reply in Slack names the model that handled the reply. You can choose a different model yourself, and admins set the default model for each channel. In a channel, the footer also carries a **Configure** link, which you open to tailor how Claude works in that channel. Replies in DMs and in org-shared channels don't have the Configure link.